**When a marketplace in a monorepo times out**

If the plugin marketplace you're adding to Claude Code (the catalog plugins are installed from) sits inside a monorepo, the clone may fail with `Git clone timed out after 120s`. One remedy is to check out only certain directories of the repository and leave the rest. List those directories in place of `<paths>` below, after the flag that limits the checkout, `--sparse`:

```shell
claude plugin marketplace add <source> --sparse <paths>
```